When a Working Group or Interest Group wants to try out an idea for the Model Context Protocol (MCP), it does not have to wait for a SEP (a formal proposal): the prototype can come first or develop in parallel with one. The group places the work in the `specification/experimental/` directory of an `ext-` repository that already exists, or starts a separate repository whose name begins with `experimental-ext-`, where nothing has a later stage. Work incubated by either route is called an Experimental extension.